Before approving new infrastructure, a manager at an online course platform asks for evidence. The developer's proposal is to look up similar past tickets for every new student message and show those to Claude, since the messages vary too much for one fixed set of samples.

That proposal is similarity search retrieval: a vector database searches a dataset of examples and returns the most relevant ones for a given query. The approach has been shown to improve classification accuracy from 71 percent to 93 percent, and Anthropic's classification recipe describes it in detail at https://platform.claude.com/cookbook/capabilities-classification-guide.

The reason to retrieve is that examples are the most effective way to improve performance, and highly variable requests make it hard to fit enough into one Claude API prompt. The developer can cite those figures, follow the recipe, and then measure accuracy on the course platform's own test tickets.